Resuming from a summary takes answers to three questions. What is already covered, settled, or completed? What remains open, unresolved, promised, or expected next? Which specifics would be hard to reconstruct, such as a name, number, date, exact phrase, link, or reference? Those specifics have to be carried over exactly. The recommended summarization prompt for Claude Fable 5.1, used when an application compacts a conversation on the client side, addresses these questions in the last three of the six items it tells the model to preserve.